`result`, a field of the `span.outcome_evaluation_end` event in Claude Managed Agents (beta), takes one of five values: `satisfied`, `needs_revision`, `max_iterations_reached`, `failed` or `interrupted`. The event ends an evaluation cycle for an outcome, a rubric-graded target, and the value indicates what occurs next. After `satisfied`, the session transitions to `idle`. After `needs_revision`, the agent begins a new iteration cycle.